**Accepted terms versus health data: what decides EFS access?**

*I thought EFS eligibility was just paperwork. Our staff organization on Claude Platform handles PHI under a BAA, so accepting the terms should unlock it, right?*

It won't. On Claude Platform, accepting the terms opens Enterprise Frontier Safeguards (EFS, in beta) only to organizations that don't process protected health information (PHI). Holding a Business Associate Agreement (BAA) with Anthropic leaves that rule as it is.

HIPAA readiness is a related blocker. An organization with that setting on can't get EFS, and the setting can't be turned off after it's enabled. Keep HIPAA readiness off for the internal organization, meaning the separate organization for your staff's use of Claude, if you want EFS there.